**Setting up a notebook to preload context while a user types**

Aisha, a data analyst, wants to test in a notebook whether a big report can be sent to Claude in the background while a colleague writes a question. She needs to know which packages and client to use.

The Claude Cookbook's speculative prompt caching example (May 15, 2025), which warms the Claude API's prompt cache before the question is submitted, uses the Anthropic Python SDK. It installs `anthropic`, plus `httpx` for downloading its source files:

```python
%pip install anthropic httpx --quiet
```

The kernel may need a restart afterwards. The example pairs the asynchronous `AsyncAnthropic` client with `asyncio`, which lets the warm-up request run as a background task, and it uses the model `claude-sonnet-5-5`:

```python
import asyncio
import httpx
from anthropic import AsyncAnthropic

MODEL = "claude-sonnet-5-5"
client = AsyncAnthropic()
```